Getting an app built by Claude into the App Store and Google Play is an option that Floot's Claude marketplace listing offers. Besides going online as a web app, the project can ship as an iOS and Android app to those two stores, the listing says. Floot is a plugin for building and hosting websites and mobile apps from Claude.